Requests to `/v1/messages`, the endpoint behind the Claude Messages API, are eligible for zero data retention (ZDR). The Messages API gives developers direct prompting access to Claude models, and its ZDR status applies to standard API calls that generate Claude responses. One exception limits this status: restrictions apply to the group of models designated Covered Models. A team with data retention requirements should therefore check whether its chosen model belongs to that group before relying on the endpoint's eligibility.